`anthropic.com/role=server` is the label that selects the server Deployments when you restart self-hosted Claude Managed Agents on Kubernetes after switching PgBouncer to session mode:

```bash
kubectl -n cma-server rollout restart deployment -l anthropic.com/role=server
```

Run it right after the change if you reloaded PgBouncer or your provider manages it. On Docker Compose, the equivalent is `docker compose restart cma-server` in the running stack's directory, with `cma-onprem` as the service name on 0.15.0 or earlier. If you run PgBouncer yourself, you can instead stop it with its `SHUTDOWN` command and start it again.